**Q: My understanding is that Anthropic's finance people chose their Claude Cowork skills by looking at the queries they were already repeating. Have I got that right?**

Yes. Anthropic's guide "How teams at Anthropic use Claude Cowork" says the finance and strategy team made the jump to building skills by encoding the four queries it kept re-running. They became these four skills:

- An insight agent that handles ad-hoc questions.
- A financial statements skill that produces standard reports.
- A variance analysis skill that explains deltas (changes in a number) rather than only flagging them.
- A dashboard builder that generates interactive HTML dashboards from a description of what the user wants to see.